**"Creating a customer service agent with client-side tools" (Claude Cookbook)**

"Creating a customer service agent with client-side tools" is a Claude Cookbook recipe published on April 3, 2024. It builds a customer service chatbot in Python on the Claude API. Three client-side tools, meaning functions that run in the developer's own code when Claude asks for them, give the chatbot its abilities: `get_customer_info` looks up a customer, `get_order_details` retrieves an order, and `cancel_order` cancels an order on the customer's behalf.